A civil engineering firm has a chat assistant that runs bridge load simulations, each taking about eight minutes. The application already told Claude that the run had started, and Claude asked to pause until there was news. Now the numbers are in, and the developer is unsure how to hand them over.

Async tools on the Claude API cover this, on models that support them. The first answer was a running result (`"status": "running"`), and the output goes back as a late result: another `tool_result` block that reuses the original call's `tool_use_id`, placed in the next `user` message. Claude's pause was a call to the wait tool, which is answered in that same message. Because this result is final, it needs no `status`.

```json
{
  "role": "user",
  "content": [
    { "type": "tool_result", "tool_use_id": "toolu_02", "content": "A result arrived." },
    { "type": "tool_result", "tool_use_id": "toolu_01", "content": "Job 12: 40 load cases ran, 1 over limit" }
  ]
}
```

Here `toolu_02` is the wait call and `toolu_01` is the simulation.